The ux-copy skill in Anthropic's Design plugin builds error messages in three parts: what happened + why + how to fix it. Its example reads: "Payment declined. Your card was declined by your bank. Try a different card or contact your bank." The first sentence reports the event, the second gives the reason, and the third tells the user what to do next.